**Model A gets prompt A, model B gets prompt B, both hard-coded. My request diff says the handoff is fine. Can I trust that?**

Confirm it against the Claude API before relying on it. With preserved thinking, the prefix check verifies that the conversation before a replayed `thinking` block is unchanged. When one model prefix-checks blocks that another model produced, giving each model its own system prompt or tool set is a break, even though neither one ever changes. Per-model prompts also make a two-request diff unreliable in both directions: it can flag a pair that the API accepts, and it can pass a pair that the API rejects. The safe setup is the same `system` and `tools` wherever one model checks another's blocks.